The project list in Claude Desktop on Claude for Government is a single list that serves both Chat, the mode for simple conversations, and Cowork, the mode for longer tasks with a local workspace folder. A user sees the same projects from either mode. That sharing stops at the individual user: projects are not shared between users. Each project is stored in the application data directory on the user's own device, and there is no service-side project store.